Clause order matters when handling errors from `query()` in the Python Agent SDK: a handler for `ProcessError` placed first also captures its subclasses. One of those subclasses is `ResultError`, so it belongs higher in the `try` block. Printing the caught exception shows the error text, which the `ResultError` message carries. This pattern needs Python Agent SDK 0.2.140 or later.

```python
from claude_agent_sdk import query, ProcessError, ResultError


async def main():
    try:
        async for message in query(prompt="Hello"):
            print(message)
    except ResultError as e:  # the subclass goes first
        print(e)
    except ProcessError as e:  # the parent class follows
        print(e.exit_code)
```